**Moving time forward in a Claude Code mod test**

To fire a Claude Code mod's timers during a test, move the mock clock from `claude-code/testing` forward. There are two ways to say how far: by an amount of milliseconds, or up to a specific time value. The relative form is `await clock.advance(1000)`, which runs every timer that comes due and finishes only after they have run, letting the next line check their effect. The absolute form is `await clock.set(5000)`, which advances to 5000 in the same manner. Both belong to the object returned by `mock.clock(on)`.